A newsroom tool has a lead agent that hands work to a publishing agent. An engineer changed the publishing agent so that an editor must approve its actions, yet fresh runs started through the lead agent still publish without pausing.

The setup uses Claude Managed Agents on Amazon Bedrock (beta), where the lead agent is a coordinator, an agent of the `coordinator` multiagent type that lists other agents. Updating the publishing agent to the `always_ask` permission policy produced a new version of it. That change doesn't reach the coordinator's new sessions until the coordinator is updated to name the new version.

So the engineer updates the coordinator as well, pointing its entry for the publishing agent at the new version. The update replaces the agent list, so it includes every listed agent and keeps the `version` of each other entry.